**Design note: a session log built from two Claude Code hooks**

The goal is one log showing which models a session used and how it ended. Two hook events supply the data: `PostModelSwitch` (Claude Code v2.1.251 or later), which runs after the session's model changes, and `SessionEnd`, which runs when a session closes.

**Parser reuse.** `PostModelSwitch` input has the same fields as `PreModelSwitch` input, including `from_model`, `to_model`, `requested_model`, `source` and `context_tokens`. Code written for the earlier event can be reused, and `hook_event_name`, set to `"PostModelSwitch"`, tells the records apart.

**Extra source values.** The parser must accept five values for `source`: `"command"`, `"picker"`, `"sdk"`, `"auto"` and `"resume"`. With `"auto"`, Claude Code changed the model itself, as in an automatic fallback, and `requested_model` is `null`. The log should therefore use `to_model` for the new model.

**Two meanings of resume.** In `PostModelSwitch`, `"source": "resume"` means the model was restored for a resumed session, and `requested_model` is the saved setting that Claude Code restored. In `SessionEnd`, `"reason": "resume"` means a session ended because the user switched away with interactive `/resume`. The two belong in separate columns.

**Exit reasons.** The reason column takes `clear`, `resume`, `logout`, `prompt_input_exit` and `other`. It leaves out `bypass_permissions_disabled`, which was removed in v2.1.234. Claude Code doesn't send that value, and any `SessionEnd` matcher naming it should go.

**Speed.** The switch hook may later also print model-specific guidance for Claude, so its logging should stay quick. If a `PostModelSwitch` hook is unfinished five seconds after the user sends the next prompt, that request leaves without the hook's output, and Claude Code attaches the output to the request after it.